**How a customer pays Anthropic decides whether your app can charge them**

Before you pass Claude API costs on to a customer, find out how their Claude organization is billed. Prepaid credits or invoiced billing, paid straight to Anthropic for API usage, qualify. Billing through the AWS, Google Cloud, or Azure marketplace does not qualify, and neither does a Claude subscription alone without the organization's own Claude API access. This is the eligibility rule of Linked billing, the Claude Platform OAuth feature (in beta) that charges an app's requests to a customer's organization.